Someone who wants to take a newsletter or campaign email from first text to results in GoHighLevel goes through several steps: writing it, checking its inbox appearance, saving a draft, scheduling it and then counting who opened, clicked, unsubscribed or was not reached. A plugin listed in the Claude marketplace on claude.com handles that sequence and waits for the user's yes before it schedules anything. It is MakeBox's Email Marketing for GoHighLevel.